**I started a cloud session in the Claude Desktop Code tab and expected to pick a folder. What changed?**

The choice depends on the environment. Normally you click the project folder control, which sits beside the environment selector in the row under the prompt box, and choose the folder Claude works in. A cloud session is different: you select repositories in place of a folder.

One more case can surprise you the same way. A saved local or SSH environment comes with its folders already defined, so if you want different folders there, you edit the environment itself.